**Briefing: Anthropic's guide "Scaling Agentic Coding Across Your Organization"**

Anthropic's guide "Scaling Agentic Coding Across Your Organization" addresses technical leaders who want to take agentic coding tools, such as Claude Code, beyond the few engineers who picked them up first. It appears among the guides on claude.com and is listed as a 37-minute read.

*Starting premise.* The guide opens with a claim about the year before it was written. During that year, according to Anthropic, agentic coding tools like Claude Code became "table stakes" for engineers, meaning a baseline expectation. The guide also describes them as "a force multiplier for organizations of all sizes," so the claim is not limited to large companies or to small ones.

*Problem addressed.* From that premise the guide draws the question that it says technical leaders face: "How do you scale agentic coding tools from a handful of early adopters to an entire engineering organization?" Its answer takes the form of best practices for rolling these tools out across an organization.

*Basis for the advice.* The recommendations come from two places. One is Anthropic's own Applied AI team, whose insights inform the guide. The other is Anthropic's customers, whose experience supplies the lessons learned that the guide passes on.